Technicians on a bottling line log faults in a C# maintenance assistant. Whenever the API halts to condense the shift's history, the app overwrites its stored messages with the recap. One morning the recap is missing, and the night shift's notes are gone with it.

The app uses threshold compaction, a beta Claude Messages API feature (header `compact-2026-01-12`), with `pause_after_compaction` turned on in its `compact_20260112` edit. A pause proves nothing about the summary, because the API pauses even when it writes none. The `compaction` block, which normally carries the summary, then has an empty content field. In C# the field is `Content` and the value is `null`. Python shows `None`, Ruby `nil`, Java `Optional.empty()`, and Go `""` in its own `Content` field.

The app should test `Content` before discarding anything, and continue with the original messages when it is `null`.